**Q: Onboarding checklist question! I have a line that says "apply for a Claude API usage tier before first call." Who do I send that application to?**

You can delete that line. Your organization is placed on a usage tier automatically, so the initial placement isn't something you apply for. A usage tier is the group of limits that governs your Claude API usage: a spend limit (maximum monthly cost) plus rate limits (maximum requests per minute and tokens per minute).

What you need to begin is a Claude Console account and a way to authenticate. A more useful checklist item is to review the limits you received at `https://platform.claude.com/spending/rate-limits` and `https://platform.claude.com/spending/spend-limits`. If they fall short, you can request higher ones.